`/portfolio-status` is a skill in the litigation-legal plugin, which Anthropic publishes in its claude-for-legal GitHub repository. It takes an in-house counsel's portfolio of litigation matters and condenses it into one rollup. That rollup covers six things: the distribution of risk, upcoming deadlines, stale matters that have gone without an update, materiality totals, the distribution of matters by stage, and flagged anomalies.